**Q: Someone said Slack's Jaime DeLanghe can assign work to an agent with just an emoji. True?**

True. In the channel of Jaime DeLanghe, Slack's Chief Product Officer, an emoji reaction adds an item to the list and an agent picks up the task. Anthropic's article on Slack's human-agent teams cites this as an example of making lightweight signals actionable, one of three practices it recommends for handoffs between agents and humans. A second is starting the day with agent-built briefings such as recaps, escalations, meeting prep and web roundups, which agents drive with human review. The third is anchoring work in a shared channel, where humans and agents triage it together and humans lead on prioritization.